**Planning memo: a finance assistant with chat and a recurring summary**

*Goal.* We want a personal finance assistant on Claude Managed Agents (beta) that talks with users in a chat and also produces a summary on a fixed timetable.

*Chat surface.* Our starting point is Anthropic's CopilotKit (AG-UI) quickstart, found at `managed-agents/copilot-kit-ag-ui` in the `anthropics/claude-quickstarts` GitHub repository. It is a finance assistant already, and its custom tools display interactive charts in the conversation. Its AG-UI adapter ties each thread to a managed session, which is a running agent instance, and delivers replies token by token.

*Division of work.* CopilotKit renders the chat. The session runs the agent loop server-side, holds the transcript, executes tools in a sandbox and streams the events that the front end displays.

*Agent definition.* Managed Agents supports agent configurations that are reusable and versioned. An agent here means the model, system prompt, tools, MCP servers and skills. We will define ours once in that form and reuse it.

*Recurring summary.* A scheduled deployment runs an agent on a recurring cron schedule, so it is the feature to use for the timed job.

*Mid-task changes.* When a user changes direction during a long analysis, the session event stream is the means of steering the agent while it runs.

*What to expect per message.* Each user event leads the service to provision a sandbox, run the agent loop, run tools, stream events and go idle. The agent emits `session.status_idle` when its work is complete, so that event marks the end of a reply.